**Found an old credential in our CI secrets and nobody remembers whose Claude organization it's tied to. Can the API tell me?**

Yes, provided it's a credential that the Admin API accepts. The `/v1/organizations/me` endpoint returns the organization that the calling credential belongs to. With Anthropic's Python SDK:

```python
import anthropic

client = anthropic.Anthropic()

org = client.organization.retrieve()

print(org.name, org.id)
```

The JSON response carries an `id`, a `type` of `organization`, and a `name`:

```json
{
  "id": "12345678-1234-5678-1234-567812345678",
  "type": "organization",
  "name": "Organization Name"
}
```

This endpoint applies to Claude Console organizations and to Claude Enterprise organizations alike. One thing to watch in CI: if `ANTHROPIC_API_KEY` and `ANTHROPIC_AUTH_TOKEN` are both set, the SDK sends the API key, so that's the credential being identified.